**Which Claude API endpoints can be charged to a customer?**

*We use the Messages API, the OpenAI-compatible endpoint, batches, and agents. Can customers pay for all of it?*

Only for the first two. Linked billing, a beta feature of Claude Platform OAuth that bills requests to a customer's linked Claude organization, has this coverage:

| Endpoint | Bills a customer? |
| --- | --- |
| Messages API, `/v1/messages` | Yes, unless the request uses billable code execution |
| OpenAI SDK compatibility, `/v1/chat/completions` | Yes |
| Message Batches | No |
| Claude Managed Agents | No |

Requests to the unsupported endpoints have to be sent as ones that you pay for. If you want another endpoint to support customer billing, ask Anthropic support.